The `client_id` parameter of a managed identity token request names which identity Azure should issue the token for. Add `client_id=<IDENTITY_CLIENT_ID>` when a resource federating with the Claude API has more than one user-assigned identity; Azure recommends always specifying it. If it is missing and the resource also has a system-assigned identity enabled, the request silently falls back to that identity, and the token fails the Anthropic federation rule's `oid` match. If there is no system-assigned identity, the request fails outright as soon as a second user-assigned identity is attached.